**Customer is leaving us. Delete their Claude API user profile first, or change my request code first?**

Change the requests first. A user profile on Claude Platform represents one end customer, and its `uprof_` ID travels on that customer's inference requests. When the customer leaves, the order is:

1. Stop sending the user profile's ID on their requests.
2. Delete the profile with `DELETE /v1/user_profiles/{id}`.

Requests that still carry a deleted ID can succeed for up to about 10 minutes, and after that the platforms that check the ID on every request reject them with a `400`.